**Remote and local Claude Code usage appear in different rows**

In the Claude API's daily Claude Code Usage Report (`GET /v1/organizations/usage_report/claude_code`, beta), usage from remote sessions, for example Claude Code on the web, is reported apart from local usage. Someone who works both ways on the same day is represented by separate rows, so a total for that person has to add those rows together. The field that tells a remote row from a local one is the boolean `is_remote`.